Someone who wants approved purchases paid from Stripe's digital wallet begins by connecting that wallet, which is called Link. The path starts at the Plugins icon in Claude Duet, continues to Payments, and ends at Link. This is the starting step for Link payments in Claude Duet, a feature that the Claude changelog introduced in beta on October 21, 2026.